**Skills API: role and header status**

Custom skill definitions on Claude Platform are managed through the Skills API. That API has left beta, so requests to it carry no beta header. It is separate from agent creation in Claude Managed Agents, which uses `managed-agents-2026-04-01`. The two meet at the skill's ID: a skill defined through the Skills API has a `skill_id`, and an agent definition refers to that ID to attach the skill.